Friction points in a product, reported as plain-language findings that a team can act on immediately, are the promised result of one Claude marketplace plugin for usability testing. The findings come from AI testers that navigate the product being tested. This account of the testers and their output is the claim made in the listing for TheySaid.